**Date check: Dreams and Claude Sonnet 5.5**

*Writing our internal timeline. Was Dreams support part of the Claude Sonnet 5.5 launch, or did it come later? And was that the only model added?*

It was reported three days after the launch, and two other models came with it. Claude Sonnet 5.5 launched on September 28, 2026. On October 1, 2026, Dreams extended its supported models to include Claude Sonnet 5.5, Claude Opus 5.5, and Claude Fable 5.1. For your timeline, note the status as well: Dreams was a research preview at the time of that update.